A cloud administrator at a publishing house is handling a ticket: the developers plan to run Claude Code from GitHub Actions through Amazon Bedrock, and they have asked him to request model access. His first thought is to request it only in the one AWS region the workflow names.

That may not be enough. When the Claude Code Base Action (`anthropics/claude-code-base-action`) runs on Amazon Bedrock, Bedrock automatically uses cross-region inference profiles for certain models. Such a profile uses more than one region, and the action's README states the condition plainly: for these models, you need to request and be granted access to the Claude models in all regions that the inference profile uses.

So the administrator checks whether the chosen model goes through a cross-region inference profile. If it does, he files access requests for every region in that profile and waits for each to be granted.